# The Claude Enterprise plan: purpose, purchase and price structure

Anthropic's Claude Enterprise plan serves organizations that need advanced security, compliance controls, and AI that scales across their teams. It is a superset of the Team plan: everything in Team carries over, and Enterprise adds further security and compliance features.

There are two routes to the plan. The self-serve route is a direct online purchase in which no salesperson takes part. The sales-assisted route means working with Anthropic's Sales team, and it suits organizations that want advanced options and dedicated support.

Enterprise is sold with a single seat type. A seat is priced per user per month and billed annually, and it gives its holder access to Claude on web, desktop, and mobile, along with Claude Code and Cowork. Price and plans are subject to change at Anthropic's discretion.

The pricing model is where Enterprise works differently from the Team plan. The seat fee pays for access to the platform and includes no usage at all. Each token that the team uses, whether in Chat, Claude Code, or Cowork, is billed separately at standard API rates on top of the seat cost. The total cost therefore has two parts: one that follows the number of seats, and one that follows what the team actually consumes.

This description applies to the single Enterprise seat. Some organizations instead hold Chat and Chat + Claude Code seats, or Standard and Premium seats, and those arrangements have plan-specific details of their own.